Environment completeness is a check on a Claude eval harness that asks whether the environment actually has what the task requires: dependencies, fixtures and reachable services. A case that fails for every variant under comparison because a package is missing measures the environment and not the model. Gaps of this kind should be distinguished from deliberate obstacles, which the eval's author placed on purpose.